# Worked example: a first Claude Code task on a flaky test

Priya has used autocomplete tools such as Copilot and Cursor, which suggest the next few lines. Claude Code works differently: it is an agent that accepts a task, then reads files, runs commands and edits multiple files until the work is finished. A tedious but not hard bug makes a good first assignment, so she picks a test that fails at random.

**1. Point at the file.** She types `@` and the start of a path, and Tab completes it. A file mentioned this way is read before Claude responds, so she neither pastes nor explains the code.

```
the test in @tests/test_checkout.py is flaky, figure out why
```

**2. Add a screenshot.** She has an image of the failure on her clipboard. On her Mac she presses Ctrl+V, since Cmd+V pastes text. Dragging the image into the terminal would also work.

**3. Redirect mid-task.** The work heads toward a module that she wants left alone. Ctrl+C cancels the current generation. She types a new direction in the same conversation, with no need to start over.

**4. Look at the reasoning.** Extended thinking is on by default, but the normal view hides it. Ctrl+O switches to the verbose transcript, where she can read it. Because the bug turns out to be tricky, she raises the depth with `/effort`. The extra latency is worth it for hard debugging and for architecture decisions.

**5. Share the result.** `/copy` places the last response on her clipboard, ready for a pull request description. For the complete record, `/export` writes the whole conversation to a file.